Guidance on writing tool descriptions and schemas that Claude understands well is kept in `references/tool-design.md`. OAuth, token storage patterns and the auth flows CIMD and DCR are handled in `references/auth.md`. Claims that depend on a version are tracked in a ledger, `references/versions.md`, which is meant to be consulted during updates. All three files ship with `build-mcp-server`, the entry skill for MCP (Model Context Protocol) server development in the `mcp-server-dev` plugin of Anthropic's `claude-plugins-official` repository.